Four trigger phrases, each containing the word "android", appear in the frontmatter of one skill in the partner-built Zoom plugin for Claude: "video sdk android", "zoom video android", "android custom video", and "android video session". Just above that `triggers` list in the YAML header, the skill carries this setting:

```yaml
user-invocable: false
```

Both entries belong to `zoom-video-sdk-android`, which covers the Zoom Video SDK for Android native apps and lives in Anthropic's `knowledge-work-plugins` GitHub repository.